A home energy advisor tells households whether to insulate the attic or replace the windows first. Its developer wants homeowners to see how the recommendation was reached, so the prompt says "list your steps, then write ANSWER:" and a regular expression splits the reply. The split fails whenever the wording shifts.

The Claude API can stream a summary of Claude's thinking, the reasoning it does before replying, ahead of the answer itself. The request enables it by setting `display` to `"summarized"` inside the `thinking` parameter. With the Python SDK and `claude-opus-5-6`, the argument to `client.messages.stream(...)` looks like this:

```python
thinking={"type": "adaptive", "display": "summarized"},
```

The summary arrives in `thinking_delta` events and the recommendation in `text_delta` events, so the app needs no marker text. Claude can skip thinking, in which case the stream opens with text. On Claude Opus 5.6, the summary shows up once the reasoning has ended.